**A command ran, failed, and lost its output**

When a command in Claude Code executes, exits with a nonzero code, and the volume holding Claude Code's temporary directory is short of space, quota, or inodes, the result carries a line naming that directory. One example says the volume holding `/tmp/claude-501` has 3 MB free, so the printed output was lost and the command's writes may have hit "No space left on device". In v2.1.309 and later, that line begins `Disk full:`, and its sibling lines begin `Disk quota used up:` or `Nearly out of inodes:`.